**`TaskOutput` (removed built-in tool, Claude Code and the Python Agent SDK)**

`TaskOutput` was a built-in tool that retrieved the output of a background task, whether that task was still running or had already completed. It also answered to the alias `BashOutput`. Claude Code v2.1.277 removed the tool. From that version on, a background task's output is obtained differently: Claude opens the task's output file with the `Read` tool. Python Agent SDK applications running on Claude Code v2.1.277 or later should expect `Read` calls where `TaskOutput` or `BashOutput` calls used to appear.